Three things look broken to the integration engineer at a legal-research marketplace. The newest list of qualifying companies returns a 404, flagging a customer returns a 403, and one customer's status is blank. The marketplace's customers send their own applications to Anthropic.

That arrangement explains the errors. When customers apply to Anthropic directly for Enterprise Frontier Safeguards (EFS), the platform doesn't get the eligibility list and doesn't mark customers. The 404 on the newest list version and the 403 on a mark are expected and need no fix.

The blank status can also be normal. A customer who applies directly has no mark, and `programs.efs` on their user profile can be empty until Anthropic approves them. Retrieve the individual profile again without any beta whose name starts with `user-profiles-`, as some leave out `programs`. If it is still empty, ask the customer where their application stands.